Test cases written at a desk can differ from what users send to a live Claude API application. If a support bot's eval holds tidy one-line questions while production traffic consists of long, rambling messages, comparing a few cases with real requests will expose the gap. An obvious mismatch of that kind should be disclosed before the numbers are presented, so readers can judge how far the scores carry over. In Claude Platform's eval health checklist, this comparison with production traffic is the realistic distribution check.